Running a test suite through an application's interface while nobody waits on the result is the kind of job that suits AI desktop control, and so is gathering information in the background. A person at the keyboard may be faster, so the work should tolerate delay and take place in a trusted environment. Keep a human overseeing anything that demands perfect precision or handles sensitive user information, and always check the actions and logs. These conditions apply to Claude's computer use tool.